"Deploying Claude across your organization" is an Anthropic guide that includes a maturity model for Claude Cowork adoption. The model pictures adoption as a ladder with five levels, numbered Level 0 through Level 4. It runs from chat Q&A at the bottom, through building things, skills and scheduled skill bundles, up to a plugin for every department at the top. Each rung builds on the one below it, and Anthropic states that nobody is expected to jump straight to the top.